**Quick mental math for Claude context sizes: how many words per 200k and per 1M tokens?**

For 200k tokens, figure roughly 150k words. For 1M tokens, the answer depends on which tokenizer the model uses:

- On the current tokenizer, introduced with Claude Opus 4.7 and used by Claude Haiku 5.5, 1M tokens is roughly 555k words, or about 2.5M Unicode characters.
- On models that came before that tokenizer, 1M tokens fits about 750k words.

Multiplying the 200k figure by five gives 750k words, which matches only the older models. When sizing text for a 1M token window on a model with the current tokenizer, use 555k words instead. All of these numbers are approximations.